**How to check a user's role in a Workspace with the Claude API**

To learn which role a person holds in a given Workspace, call the Claude API's Get Workspace Member endpoint and look at one field of the response. The steps below use curl from a shell.

1. Put the Workspace's ID in the shell variable `WORKSPACE_ID`, the user's ID in `USER_ID`, and your API key in `ANTHROPIC_API_KEY`.

2. Send the request:

```bash
curl https://api.anthropic.com/v1/organizations/workspaces/$WORKSPACE_ID/members/$USER_ID \
    -H 'anthropic-version: 2026-10-21' \
    -H "Authorization: Bearer $ANTHROPIC_API_KEY"
```

3. Find `workspace_role` in the JSON that comes back. That field holds the user's role in the Workspace you named. In Anthropic's example response its value is `"workspace_admin"`.

Each of the two `-H` options adds a header. The first, `anthropic-version`, is a string header that this endpoint treats as optional, and the command above sets it to `2026-10-21`, the same value as Anthropic's example request. The second authenticates the call by passing the API key as a bearer token, which means that the word `Bearer` comes first in the `Authorization` header and the key follows it.

The quoting differs between the two headers. The version header is fixed text and sits in single quotes. The authorization header is in double quotes so that the shell replaces `$ANTHROPIC_API_KEY` with the actual key before curl sends the request.